**Logging a script next to what it printed**

Say you want a log entry that pairs the code Claude ran with the lines it printed. With programmatic tool calling on the Claude API (which depends on code execution version `code_execution_20260120` or later), the code sits in a `server_tool_use` block with an `id` like `srvtoolu_abc123`. A later block repeats that value as its `tool_use_id` and nests the printed text under `content`, in `stdout`:

```json
{
  "type": "code_execution_tool_result",
  "tool_use_id": "srvtoolu_abc123",
  "content": {
    "type": "code_execution_result",
    "stdout": "Top 5 customers: [...]",
    "stderr": "",
    "return_code": 0,
    "content": []
  }
}
```

That later block, which marks the run as completed, is `code_execution_tool_result`.